**I maintain typed models for Claude Skills API responses. Which object shapes and type names differ once `skills-2025-10-02` is no longer sent?**

Three of the differences to model are `source`, `directory` and the response types.

`source` turns from a string (`"custom"` or `"anthropic"` in the beta) into an object such as `{"type": "custom"}`, so read `source.type`. The example catalog value is `"anthropic_example"`.

The version object loses `directory`. In the beta that field always equals the Agent Skill's `name`, so the name gives you the same information.

Response types are consolidated into `Skill`, `SkillVersion`, `DeletedSkill` and `DeletedSkillVersion`. The beta has one type per operation, including `CreateSkillResponse` and `GetSkillResponse`. Requests that keep the header keep the beta shapes.